**My understanding is that the differentiation skill builds all its Word files with a single command instead of one per document. Is that right?**

Yes. The k12-lesson-differentiation skill, part of the anthropics/k12-teacher-skills repository from Anthropic, renders all four of its Word documents with one command, which Claude runs in the same turn:

```bash
bash scripts/render_all.sh differentiation.json "$OUTPUT_DIR"
```

The first argument, `differentiation.json`, is the file the documents are rendered from, and `$OUTPUT_DIR` is the directory that receives the output. That single run produces the teacher plan and the worksheets for groups A, B and C.